Facing a folder of the target's supplier and customer agreements, a contracts manager hopes one rule of thumb will show which counterparties must approve the deal. The closing-checklist skill in the corporate-legal plugin of Anthropic's claude-for-legal repository takes a different view. According to the skill, whether a material contract requires consent depends on two things: the default rules of the contract's governing law, and the specific anti-assignment language in that contract. Since the answer rests on each agreement's own law and wording, the skill tells Claude to research the applicable rule contract by contract rather than assume a default. This guidance belongs to Mode 1, the step that first builds the closing checklist. In the skill's template, a consent item such as "Acme Corp consent to assignment" cites its basis as "Schedule 3.12(a)(4); Acme MSA §14.2".